Brief-section-drafter, a skill in Anthropic's claude-for-legal repository, runs a theory check before any writing begins, asking what the planned part of the brief needs to accomplish for the case theory. A statement of facts should frame the story so the theory is the natural reading. An argument should connect the law to the facts in a way that supports the theory. If the draft would contradict the theory, Claude is told to stop, because either the theory or the drafting approach is wrong: "Flag it, don't paper over it."